Deloitte appears in the Claude Service partners directory as a Global Premier partner, one of the certified experts that organizations can bring in to roll out Claude. According to its listing, Deloitte provides audit, consulting, tax and advisory services. It says its clients include nearly 90% of the Fortune 500 and more than 8,500 U.S.-based private companies.